The prompt generator, automatic test case generation, and output comparison mode reached Anthropic's Developer Console in two releases during 2024. The prompt generator came first, on May 10, 2024, and helped developers guide Claude to generate prompts tailored to their tasks. The other two arrived together on July 9, 2024: one used Claude to generate test cases for prompts, and the other compared outputs from different prompts side by side.